**When Claude Code ignores project rules**

Project instructions that Claude Code fails to follow are often too long, too vague or buried in prose. The cure for length and vagueness is cutting down to the rules that actually matter. Buried rules should move near the top and be phrased as imperatives, in the style of "Never X. Always Y." Content worth keeping is whatever tooling cannot enforce and a newcomer would miss on the first day, like "deploy from release, not main." All of it should fit in under two screens of the automatically loaded file, `CLAUDE.md`.